**What ID do I pass to read or change the RBAC group default for Claude Code managed settings? I figured it would be something like "default" on the normal groups endpoint.**

You pass no ID. The Anthropic Go SDK gives the RBAC (role-based access control) group default its own beta service, `client.Beta.Organization.ClaudeCode.ManagedSettings.RBACGroupDefault`, with only two methods. `Get` sends GET and `Update` sends POST, both to /v1/organizations/claude_code/managed_settings/rbac_group_default.

```go
svc := client.Beta.Organization.ClaudeCode.ManagedSettings.RBACGroupDefault

var query anthropic.BetaOrganizationClaudeCodeManagedSettingRBACGroupDefaultGetParams
current, err := svc.Get(ctx, query)

var params anthropic.BetaOrganizationClaudeCodeManagedSettingRBACGroupDefaultUpdateParams
updated, err := svc.Update(ctx, params)
```

Each method takes just a context and its params value, and each returns `*anthropic.BetaClaudeCodeRBACGroupDefaultManagedSettings` with an `error`. The write method here is named `Update`, whereas the per-group `RBACGroups` service calls its write method `Set`.